Testing the Anthropic SDK for TypeScript on Node 20, 22 and 24 in a single invocation means repeating certain ecosystem test projects, those whose `project.json` sets `perNodeVersion`, under each installed major rather than only the current `node`. The runner looks for every major in the install locations of actions/setup-node, nvm, fnm or volta, or in the bin directory named by `$ECOSYSTEM_NODE_<major>`. The option that triggers this repetition is `--node-versions`:

```sh
pnpm test:ecosystem --node-versions 20,22,24
```